SEP-2468, a Model Context Protocol (MCP) proposal created 2026-03-25, sets an expectation for how MCP SDKs accept the `iss` parameter, the issuer identifier carried in an authorization response. SDKs are expected to widen their authorization callback signatures additively, and the proposal gives an optional `iss` argument as its example. The purpose is source compatibility: call sites written before the change continue to compile after the SDK is upgraded.